# How to Check a Slash Command File's Syntax and Structure

These steps follow Level 1 of testing-strategies.md, the testing guide in the command-development skill of the plugin-dev plugin (Anthropic's claude-plugins-official repository). Level 1 examines three properties of a Claude Code slash command file: the syntax of its YAML frontmatter (the block between `---` lines at the top), its Markdown format, and where it sits and what it is called.

**1. Confirm the location.** This line prints "Found" or "Missing":

```bash
test -f .claude/commands/my-command.md && echo "Found" || echo "Missing"
```

**2. Confirm the extension.** List the Markdown files in the commands folder and look for yours:

```bash
ls .claude/commands/*.md
```

**3. Count the frontmatter markers.** A block that is both opened and closed should give a result of 2:

```bash
head -n 20 .claude/commands/my-command.md | grep -c "^---"
```

**4. Automate the checks.** The guide's example script, validate-command.sh, takes the file path as its first argument. It exits with status 1 when the file does not exist, when the name does not end in `.md`, or when the file is empty. Its frontmatter test is conditional:

```bash
if head -n 1 "$COMMAND_FILE" | grep -q "^---"; then
  # Count frontmatter markers
  MARKERS=$(head -n 50 "$COMMAND_FILE" | grep -c "^---")
  if [ "$MARKERS" -ne 2 ]; then
    echo "ERROR: Invalid YAML frontmatter (need exactly 2 '---' markers)"
    exit 1
  fi
  echo "✓ YAML frontmatter syntax valid"
fi
```

A file whose first line does not begin with `---` skips this block entirely. When the first line does begin that way, the script searches the first 50 lines, a wider window than the 20 lines of the manual check, and demands exactly two markers there. A file that passes everything gets the message "✓ Command file structure valid".